**Decision guide: demo mode or an API key for OilPriceAPI in Claude**

The OilPriceAPI plugin, an energy commodity MCP server that can be added to Claude, runs either with an API key or without one. Running it without a key is called demo mode. The choice depends on how much of the plugin's coverage a task needs.

| | Demo mode | With an API key |
|---|---|---|
| Key required | None | A free key from oilpriceapi.com |
| What the listing says | "Works instantly" | "unlocks everything" |
| Commodity coverage | A limited set | The full offering |

**Choose demo mode** when the goal is to try the plugin right away and a restricted group of commodities is acceptable. The listing does not say which commodities belong to the demo set, so a user should not assume that a particular one is included.

**Get the free key** when the work depends on the whole range that the listing advertises. That range includes live spot prices for 70+ commodities, among them gasoline, diesel, natural gas, WTI and Brent.

The key is also the listing's stated route to everything else on offer. Apart from spot prices, the server supplies futures curves, historical data, refining spreads, OPEC production, rig counts, price alerts and market briefs that span multiple commodities. The only restriction that the listing attaches to demo mode is the smaller commodity set; it does not break down these data types by mode.